**My teammate says the version and beta headers are mandatory when deleting a session on Bedrock. True?**

Both are marked optional. The Claude API beta endpoint Delete Session (Amazon Bedrock), called with `DELETE /anthropic/v1/sessions/{session_id}` to remove a Managed Agents session permanently, accepts two optional headers. The first, `anthropic-version`, is a string. The second, `anthropic-beta`, is an array of `AnthropicBeta` values.

Although they are optional, Anthropic's example request for this endpoint sends both of them:

```bash
-H 'anthropic-version: 2026-10-21' \
-H 'anthropic-beta: managed-agents-2026-04-01'
```

If you want your call to match that example, include the two headers with these values.